`model.speed` and `model.inference_geo` are the two agent settings in Claude Managed Agents that can lift token prices above a model's standard rates. With `model.speed` set to `"fast"`, fast mode premium pricing applies. With `model.inference_geo` pinned to `"us"`, every token consumed by sessions running that agent costs 1.1x the standard rate. That 1.1x is the data residency multiplier, identical to the one for US-only inference on the Messages API.